Because Anthropic's other documentation pages on Enterprise Frontier Safeguards (EFS) are written about the Claude Console, they are not the place for a customer on Google Cloud's Agent Platform to settle how the beta feature handles certain topics. Someone who wants to know about Safety Cases or Transcripts there, or about keys and storage, needs a different route. That route is to ask the Anthropic account team.